**CLAUDE.md versus a `SessionStart` hook in Claude Code**

CLAUDE.md is the option to consider in Claude Code when context should be injected on every session start. It is an alternative to using a `SessionStart` hook, a user-defined shell command whose plain-text stdout is added to Claude's context, for that job. A `SessionStart` hook with the `compact` matcher covers a different need: restoring critical details after compaction has summarized a conversation whose context window filled up.